**Ending helpers that are still waiting for instructions**

Once a helper has sent its report in the Claude Cookbook's async subagents recipe (June 2026, Python SDK with asyncio), it calls `wait_for_message` and stands by for more work from the lead. When the lead has nothing further to assign, it dismisses those waiting helpers by listing their names, and it gets back `cancelled: helper1, helper2, helper3`. The tool for this step, defined in the recipe's `SUBAGENT_TOOLS` list, is `kill_subagents`:

```
kill_subagents({'subagent_ids': ['helper1', 'helper2', 'helper3']})
```